**I've been treating the secret as something you send once, at creation. A teammate says some edits to a Claude Tag Bundle credential need it again. Who's right?**

Your teammate is. A Bundle credential is the stored secret that lets Claude call an outside service from Slack, and some updates to it through the Claude Tag API must carry the secret in the same request. Adding a host is one such update: you send the new host list together with the `auth` object that holds the secret.

No response from this API contains the secret, so you can't read it back and resend it. Keep your own copy available to whatever system makes these edits. The Claude Tag API is in beta and is available to Claude Enterprise organizations only.